**Reasons a Claude Desktop migration keeps waiting**

Four conditions can hold up a user's move from a cloud provider to Claude Enterprise. Anthropic may have paused a step, the skills settings that IT turns on may still be off, tasks may run only in the VM sandbox, or the user may not have reopened Claude Desktop yet. In these cases the user's entry can remain `in_progress` in the status file, `history-import-status.json` (Claude Desktop 4.16336.0 and later). A deleted copy of that file comes back when Claude next starts while signed in to the organization.